Extending or shortening the life of an existing Claude Developer API key can't be done, so a different end date takes a new key. The decision is made once, during creation at `platform.claude.com/keys/api-keys` in the Claude Console. There you can take one of four presets (30 days, 7 days, 1 day, or 3 hours), enter your own date and time, or go with **Never**, as far as any maximum expiration policy in your organization permits. This permanent choice is the key's expiration.